**Q: From memory, the Polar Analytics plugin gives Claude 11 tools, and report generation is among them. Can you confirm?**

Your memory is right on both counts. The Claude marketplace listing for Polar Analytics shows 11 tools, and `generate_report` is one of them. The full list is:

- `get_context`
- `list_dashboards`
- `get_dashboard_details`
- `list_dimensions`
- `get_dimension_values`
- `get_view_details`
- `get_metrics`
- `get_custom_dimension_details`
- `generate_report`
- `generate_app_report_link`
- `rate_report`

Going by the names, three tools mention reports (`generate_report`, `generate_app_report_link` and `rate_report`), two mention dashboards (`list_dashboards` and `get_dashboard_details`), and three mention dimensions (`list_dimensions`, `get_dimension_values` and `get_custom_dimension_details`). The remaining three Polar Analytics tools are `get_context`, `get_view_details` and `get_metrics`.